**Round 2 of my Claude eval produces a web page per case. I'd love to see each page right under the reply that made it. What does my runner write?**

Your runner does two things in the `/claude-api hillclimb` workflow. First, it saves the page to disk under the variant directory, which is that round's folder, such as `v2/`. Second, it adds `attachments` to the turn that produced the page in the trace file, the JSON list of conversation turns:

```json
{"role":"assistant","content":"...","attachments":[{"kind":"html","ref":"v2/out/case_3.html"}]}
```

Write `ref` relative to the flow root, which is why this path begins with `v2/`. The full report viewer then renders the page below that assistant turn.